**We use in-app AWS sign-in, and our devs want Code sessions on a remote Linux box with no browser. How does that box authenticate?**

It uses an AWS profile that lives on the host. When Claude Desktop on 3P (third-party inference) is configured with the `inferenceBedrockSso*` keys, a Code session over SSH to a Linux or macOS host signs in with one of that host's profiles, namely one that uses the configured account (`inferenceBedrockSsoAccountId`) and role (`inferenceBedrockSsoRoleName`). Each user creates that profile on the host:

```bash
aws configure sso --use-device-code
```

This command needs no browser on the host, so your box is fine. The Bedrock Mantle provider ignores the `inferenceBedrockSso*` keys, so this setup does not apply to it.